Morgan Stanley worked with Anthropic to create agents that trace information and investigate exceptions, according to an article dated Dec 18, 2026 on Anthropic's Claude enterprise announcements page. The article, titled "Morgan Stanley works with Claude to investigate financial differences and help fund administration", said the agents gave finance and fund specialists more time for work that requires their judgment.